**Q: I'm new to this. Beyond transactions and journals, does the Kick plugin for Claude have anything for documents or reports?**

It has tools for both. Kick is an accounting ledger with a plugin in the Claude marketplace, and its tool list includes two document tools, `documents_query` and `documents_download`, and one named for reports, `reports_query`. Three more query tools appear next to those: `entities_query`, `activity_query` and `tasks_query`. The list also has a pair of context tools, `context_browse` and `context_resolve`. The full group of eight looks like this:

```
documents_query
documents_download
entities_query
activity_query
tasks_query
reports_query
context_browse
context_resolve
```